**SDK reference implementation for MCP tasks and events: when, and who?**

The target date is "End April", and nobody is named for it yet. The Model Context Protocol (MCP) Tasks and Events Working Group tracks a work item called "Reference implementation in Tier-1 SDKs". Its champion is marked TBD, and the charter gives the item no status. By reference implementations, the group means SDK components that demonstrate server-initiated notifications and client-side callback handling. This is the only one of the group's three active work items with a target date.